**Speaking and listening in HIPAA-configured Claude Code and Cowork sessions**

Members who want to speak their input or have text read aloud while handling protected health information (PHI) can do so in local Claude Code and Cowork sessions, provided their Claude Enterprise organization has applied the HIPAA configuration. That setting places sessions running on a member's computer under Anthropic's Business Associate Agreement (BAA). The covered features are voice dictation, transcription, voice mode and read-aloud, and they are marked Available, meaning no Owner has to turn them on individually.